**Q: I keep asking an AI to do the same data job and I want it done the same way each time. Someone mentioned Recipe360. What is it, and does my data go somewhere else?**

Recipe360 is a plugin listed in the Claude marketplace on claude.com. Its listing makes three claims about how your data workflows run: your AI carries them out the same way every time, this holds on any model, and every run leaves a record. On your second question, the listing says the data remains with you, in these words: "Your data stays on your computer." These statements come from Recipe360's marketplace listing, which also offers an "Add to Claude" link.